**How EFS ZDR changes the meaning of "not stored"**

Enterprise Frontier Safeguards ZDR (EFS ZDR) is a beta zero data retention arrangement for the Claude API, and it narrows how the eligibility tables should be read. "Not stored" refers to Anthropic only, because Sealed Safety Data is sent to storage that the customer owns. The EFS ZDR ratings cover `api.anthropic.com` and no other host. They begin to apply once the organization's EFS setup takes effect.